With `main.tf` finished and saved beside Anthropic's unpacked `module` folder, an engineer at a farm-advice app for agricultural co-ops still has no buckets for the co-ops' retained Claude prompts and responses. Only the final commands remain.

For Enterprise Frontier Safeguards (EFS), in beta (Preview) on Claude models on Google Cloud (Google managed), four commands create the Cloud Storage buckets, using Terraform 1.9 or later:

```bash
gcloud auth application-default login
terraform init
terraform plan -out=efs.plan
terraform apply efs.plan
```

The first command is a separate sign-in from the `gcloud auth login` used to prepare the gcloud CLI. The plan is written to `efs.plan`, and the last command applies that file. Beforehand, confirm that `storage.googleapis.com`, `cloudkms.googleapis.com` and `iam.googleapis.com` are enabled in the bucket project, and check each bucket's name and location, since neither can be changed later.